The fetch of a federation issuer's JWKS, the set of signing keys used for signature verification, can be verified over TLS against a custom certificate authority. Supplying one is optional, and it is recorded as PEM text. In the Anthropic Terraform provider, the `anthropic_federation_issuer` data source shows it under both `jwks.discovery` and `jwks.explicit_url`, in each case as `ca_cert_pem`.

```hcl
output "explicit_url_ca" {
  value = data.anthropic_federation_issuer.idp.jwks.explicit_url.ca_cert_pem
}
```